A PHP application reaches Claude Opus 5.6 by passing three named arguments to a Messages API call: `model`, the camelCase `maxTokens`, and `messages`, an array of entries with `role` and `content` keys. Claude's answer comes back on the `content` property.

```php
<?php

require 'vendor/autoload.php';

use Anthropic\Client;
use Anthropic\Messages\Model;

$client = new Client();
$reply = $client->messages->create(
    model: Model::CLAUDE_OPUS_5_6,
    maxTokens: 1024,
    messages: [['role' => 'user', 'content' => 'Write a short welcome email']],
);
print_r($reply->content);
```

Both imported classes ship in the Anthropic PHP SDK, which `composer require "anthropic-ai/sdk" "guzzlehttp/guzzle:^7"` installs together with Guzzle.